**I've got a few Claude API keys lying around and I'm honestly not sure which organization each one goes with. Is there a call that tells me?**

There is. The Claude API's Get Current Organization endpoint retrieves information about the organization associated with the authenticated API key:

```
GET /v1/organizations/me
```

The path ends in `me` and contains no organization ID, because the key that authenticates the request determines which organization is described. The information you get back concerns the organization tied to whichever key you used for the call.